An internal wiki team already has an MCP server that exposes page search and page editing as tools. A Ruby developer building a documentation assistant has begun writing an adapter by hand: list the server's tools, copy each schema into a Claude tool definition, and forward every call to the server.

That adapter duplicates something the Claude SDK provides. The tool runner (beta) is the SDK helper that runs the agentic loop, executing tools and feeding results back to Claude until it stops calling them. Every SDK that has the runner can also turn an MCP server's tools into runner tools. Those SDKs are Python, TypeScript, Java, Go, Ruby, PHP and C#. The Ruby developer can drop the home-made bridge, use the SDK's conversion, and give the resulting wiki tools to the runner. Rust has no tool runner and is not among the seven.